**Better results without prompt engineering expertise**

Not everyone who works with Claude is an expert in prompt engineering, and they don't need to be if someone else has already done that work. The developer of a Model Context Protocol (MCP) server can write and test the instructions once, then offer them to everyone using the server. The MCP feature that carries these developer-tested instructions is the prompt, a pre-written template defined on the server.